**Flags preserved by `/bg` and `←`-detach in Claude Code 2.1.143**

`/bg`, the Claude Code command that moves a session to the background, preserves more flags as of version 2.1.143. It keeps `--mcp-config`, `--settings`, `--add-dir`, `--plugin-dir` and `--strict-mcp-config`, so backgrounded sessions retain their MCP servers and settings across respawn. Both `/bg` and `←`-detach preserve `--fallback-model`, which lets backgrounded workers degrade to the fallback model on overload instead of hard-failing. Both also preserve `--allow-dangerously-skip-permissions`.